**Where inputs belong in a generated model**

All inputs to a model go on a tab named Inputs, and cells that perform calculations hold only formulas. A hardcode, meaning a value typed in directly, is not allowed in a calculation cell. So a revenue figure is entered on the Inputs tab, and a calculation sheet reaches it with a reference such as `Inputs!C2`. Anthropic's financial-services repository sets this requirement for headless Excel files in xlsx-author, a skill of its earnings-reviewer plugin.